**`scope_id` on the files list call (Python)**

`scope_id`, given a session ID, makes `client.beta.files.list` in the Python SDK return that session's files from a self-hosted Claude Managed Agents server, where the Files API is in preview. The result includes files that the client uploaded itself, and uploads can't be downloaded. Test `file.downloadable` to keep only the files that can be:

```python
betas = ["managed-agents-2026-04-01", "self-hosted-files-2026-12-09"]

for file in client.beta.files.list(scope_id=session_id, betas=betas):
    if file.downloadable:
        print(file.id, file.filename)
```